A team behind a language-tutoring app is choosing among Claude models. The app rewrites its system prompt whenever a learner moves up a level, and it sends Claude's earlier thinking blocks back each turn. Before choosing, the team wants to know which models will notice the rewrite.

The mechanism is the prefix check, which compares everything before a returned thinking block (`system`, `tools`, and earlier messages) with what was there when Claude produced it. Nine models have preserved thinking and run it on the Claude API and some cloud platforms:

- Claude Fable 5.2 and Claude Fable 5.1
- Claude Mythos 5.2 and Claude Mythos 5.1
- Claude Opus 5.6 and Claude Opus 5.5
- Claude Sonnet 5.6 and Claude Sonnet 5.5
- Claude Haiku 5.5

On any of them, the app should stop changing `system` and append the new instructions as a `role: "system"` entry in `messages`.